**Q: Simplest deployment seems to be one VM holding the desktop, my agent script and my API key, reused across sessions. Any problem with that for the computer toolset?**

That layout misses the recommended isolation on two counts. For a desktop driven by the Anthropic Python SDK's computer toolset (beta class `BetaAbstractComputerToolset20260801`), give each session its own container or VM. Keep the model loop, the toolset and the API key outside it, and let your driver reach in through its backend, such as a VNC client or a remote-desktop API. The desktop environment should hold no credentials and no host mounts, and its outbound network access should cover only the hosts the task needs. The reason is that on-screen content can steer the model into unwanted actions.